**Q: Should everything in my Claude prompt be phrased as a command? And do I need to justify my rules?**

Not everything should be a command. In a prompt for an app on Claude Platform, state the context (what the reply is for, where it goes, who reads it) as facts. Write the output format and the constraints as instructions. Then add the reason to any instruction whose purpose Claude couldn't guess. In a dental reminder prompt, "this reminder goes out as a text and nobody checks it first" is a fact. "Leave out the treatment name" is an instruction, and its reason is worth attaching: the text can show on the patient's locked phone, where other people can see it.